**Q: Any cheap trick for more accurate clicks with Claude's computer use tool? I can't change my environment, only how I build the messages.**

Check the order of the blocks in your user turns. A user turn's `content` array can hold both your instruction text and a screenshot as an `image` block, and the text should come first. Providing the description of the target before the image is processed improves click accuracy.

For example, if you want the Export button in a toolbar clicked, make the first element of `content` the text "Click the Export button in the toolbar" and make the screenshot the second element. Nothing has to be added or removed. If your code currently appends the instruction after the image, swapping the two is the whole change.